Not every action left over after permission rules and auto-approval reaches the classifier model in Claude Code's auto mode. By default, certain critical-path removals are handled without it, and so are certain tool calls made by a mod. An installed mod is able to approve an action too. Hooks offer one more path around the review: an action can bypass the classifier when a `PreToolUse` hook returns `"allow"` for it.